An MBA intern opens a deal spreadsheet and hesitates. He wants to change the growth rate but can't tell which cells are safe to overwrite and which hold calculations.

The Excel model that Claude built in Claude Academy's "Build financial models" example addressed this with color. All of its formulas were functional, and its color coding followed private equity standards:

- **Blue** for inputs
- **Black** for calculations
- **Green** for cross-sheet references, meaning cells that draw on another sheet

On the Financial Model sheet, the 5-year projections had blue-text assumption cells, with automatic calculations running through the P&L (profit and loss statement) and cash flows. In a model laid out that way, the intern edits the blue cells and leaves black and green alone. The example prompt had asked Claude for private equity formatting, an intentional color scheme and working formulas.